Rafael operates an agent that triages maintenance tickets for a property manager. His requests use one particular thinking mode, and the backup model he listed for policy declines doesn't support it. He wants to know which mode the backup attempt will end up with.

His mode is the thinking `type` called `between_tools`, and the Claude API's beta Messages API has a specific rule for it under the `server-side-fallback-2026-07-01` beta header. The rule covers an entry in the `fallbacks` list (the substitute models on a `/v1/messages` request) when three conditions hold: the entry leaves out `thinking`, the request's thinking `type` is `between_tools`, and the entry's `model` doesn't support `between_tools`. The fallback attempt then uses `disabled`, if that model supports it.

Should the model not support `disabled` either, the attempt uses the thinking `type` that the model uses when a request leaves out `thinking`.